Logging code for failed Claude API calls has to cope with errors that carry no HTTP details. The Anthropic TypeScript SDK throws an `APIError` subclass both when the API returns a 4xx or 5xx response and when it cannot connect at all. Only a response has a status code and headers to expose. With one, `err.status` and `err.headers` are filled in, and without one they are both `undefined`. That is the reason for the `?.` in this lookup:

```typescript
const retryAfter = err.headers?.get("retry-after");
```